# How to choose the account behind a Claude Tag connector

Claude Tag, which is Claude working in Slack, uses its own service credentials in channels and not the account of the person who tagged it. Slack activity comes from the Claude app and code work from the Claude GitHub App. For every other tool, a connector holds the credential of a service account, and an Owner or a Claude Tag admin adds that connector. These steps cover picking the account.

1. **Create a dedicated identity for the service.** Use an account you control, such as a `claude@yourcompany.example.com` seat or the tool's native service account. Avoid a personal login. Repeat this for each service you connect.

2. **List what the account can read and write.** The connector's credential belongs to the agent identity, and everyone in the channels where it applies shares it. Any member of those channels can ask Claude to act with it. If the account can edit every ticket in an issue tracker, every member of those channels can have Claude edit those tickets.

3. **Compare that list with the channels' membership.** An admin chooses where a connector applies, from every channel down to one. Be aware that the first credential added for a service on the **Claude's connectors** tab applies in all of Slack as soon as it is saved.

4. **Confirm the audit trail.** With a dedicated account, the agent's actions appear separately in the tool's own logs, distinct from any employee's activity.

5. **Note how to revoke it.** Removing a dedicated account's access stops the agent without affecting a person. A personal login offers neither this clean revocation nor the separate record, and it makes whatever that person's account can reach available to the whole channel.